**Runbook: two kinds of token rotation in Claude Managed Agents (Ruby SDK)**

New tokens have been issued, and the first step is to work out where the old one is stored. Claude Managed Agents keeps MCP server credentials in vaults and keeps a mounted repository's GitHub token on the session resource. Each location has its own update method in the Ruby SDK's `client.beta` namespace.

**Procedure A: an OAuth credential in a vault.** Use this when, for example, a Slack token has been refreshed. Pass the credential ID positionally and the vault ID by keyword. This differs from `credentials.create`, which takes the vault ID as its first positional argument.

```ruby
client.beta.vaults.credentials.update(
  credential.id,
  vault_id: vault.id,
  auth: {
    type: "mcp_oauth",
    access_token: "xoxp-new-...",
    expires_at: "2026-05-15T00:00:00Z",
    refresh: {refresh_token: "xoxe-1-new-..."}
  }
)
```

**Procedure B: a repository's authorization token.** A repository is mounted at session creation through an entry in `resources` made of `type: "github_repository"`, `url` (such as `"https://github.com/org/repo"`), `mount_path` (such as `"/workspace/repo"`) and `authorization_token`. To replace that token on the existing session, look up the resource ID and update the resource:

```ruby
listed = client.beta.sessions.resources.list(session.id)
repo_resource_id = listed.data.first.id

client.beta.sessions.resources.update(
  repo_resource_id,
  session_id: session.id,
  authorization_token: "ghp_your_new_github_token"
)
```

`listed.data.first` suits a session whose only resource is the repository. When files or other repositories are also attached, select the right entry, and remember that a memory store entry has no `id`.

**The shared argument order.** Both updates put the item being changed first and name its parent with a keyword: `vault_id:` for a credential and `session_id:` for a resource.